A veteran English teacher has been assigned a world history class and wants to know where students will stumble and how one day fits the larger unit. A social studies plan from the `k12-lesson-plan-creation` skill for Claude for Teachers is designed to answer both.

The plan states the unit-level compelling question and the narrower supporting question that this single lesson investigates, one of the 3–5 that would make up the full unit. "Lesson goals & background for the teacher" then lists 1–2 lesson goals written as SWBATs and the specific prior knowledge assumed. It names 2–3 anticipated challenges, each laid out as what students do, why it happens, and the teacher move. It also gives 4–6 key vocabulary terms, defined at grade level and each introduced at the moment the lesson needs it.